**Q: I'm a bench scientist, and our data engineer wants actual code she can run on our cell counter files. Can the instrument-data-to-allotrope skill produce something I can just send her?**

Yes. The instrument-data-to-allotrope skill, part of the bio-research plugin in Anthropic's knowledge-work-plugins repository, generates standalone Python parser scripts that scientists can hand off to data engineers. Its `export_parser.py` script takes an input file, a vendor and an output name:

```bash
python scripts/export_parser.py --input "data.csv" --vendor "VI_CELL_BLU" --output "parser_script.py"
```

The skill describes the exported script as having no external dependencies beyond pandas/allotropy, where allotropy is the library it prefers for parsing instrument files. It also says the script includes inline documentation, can run in Jupyter notebooks and is production-ready for data pipelines.